**`.claude/settings.local.json` and MCP approvals in Claude Code**

`.claude/settings.local.json` can approve a project's `.mcp.json` Model Context Protocol (MCP) servers as long as git doesn't track the file. Claude Code runs git to find out whether it is tracked, and it performs that check only in a trusted folder. In a folder you've never trusted, the file's approvals therefore wait until you accept the workspace trust dialog. Your own configuration home is exempt from the wait: that means your home directory, or a directory whose `.claude` you've set as `CLAUDE_CONFIG_DIR`. This behavior applies from v2.1.207.